**Q: Python can do the math easily. Why does the xlsx skill in the claude-agent-sdk-demos Excel demo insist on Excel formulas, and does that apply to simple things like ratios?**

The skill's reason is that the spreadsheet should remain dynamic and updateable, able to recalculate when its source data changes. A value computed in Python and written into a cell is hardcoded, so it stays fixed.

The `xlsx` skill labels this rule critical and tells Claude to always use Excel formulas instead of calculating in Python and hardcoding the result. Simple math gets no exemption. The rule applies to all calculations, and totals, percentages, ratios and differences are named explicitly.